Linking GitHub to Claude Code cloud sessions from the terminal takes two sign-ins before anything else. GitHub comes through `gh auth login` in the shell, needed only if the GitHub CLI isn't authenticated yet. Claude comes through `/login` in the Claude Code CLI with a claude.ai account; authenticating by API key doesn't qualify, and the **Login method** row of `/status` reveals which kind you have. Once both are in place (and, on Team and Enterprise plans, an Owner has enabled Quick setup), run this command in Claude Code and confirm its prompt:

```text
/web-setup
```